# Support thread: saved Claude Haiku 5.5 chats after a company reorganization

**Question.** Our travel-planning bot stores whole conversations, `thinking` blocks included, and sends them back to Claude Haiku 5.5 when a customer returns. After a reorganization we have a second account, not linked to the first, and would like to serve all traffic from it. We also want to shorten old turns, because input usage keeps climbing. Is either plan safe?

**Answer.** Neither plan works as described.

On the account move: a thinking block from Claude Haiku 5.5 is valid in the account that produced it or in an account linked to that one, and nowhere else. An unlinked second account falls outside that rule. Record the originating account with each saved conversation and replay the conversation through that account. The restriction matters only to applications like yours, which store conversations and replay them through a different account.

On shortening turns: because you send thinking blocks back, treat the history as append-only. New turns go on the end and earlier turns stay untouched, since changing an earlier turn invalidates the thinking blocks.

**Follow-up.** Why does input grow faster than it did on Claude Haiku 4.5, and what can we do about it?

**Answer.** One cause is retention. Claude Haiku 4.5 held only the latest turn's thinking blocks in context. Claude Haiku 5.5 holds the blocks from all earlier assistant turns, and each counts as input tokens. The feature for dropping older blocks is thinking block clearing.